A chess-coaching app reads its Claude model name from a config file that several people edit. Its developer has been finding throughput ceilings by sending test traffic until requests slow down.

The Rate Limits API, part of the Admin API, answers this directly. Several model versions share one set of limits, called a rate limit group. Calling `/v1/organizations/rate_limits` with the `model` query parameter returns only the entry that contains that string, and either a model ID or an alias works.

```python
import anthropic

client = anthropic.Anthropic()  # Admin API key in ANTHROPIC_API_KEY
for entry in client.organization.rate_limits.list(model="claude-opus-4-7"):
    print(entry.models)
    for limit in entry.limits:
        print(limit.type, limit.value)
```

This Python lookup belongs to the organization endpoint alone. `/v1/organizations/workspaces/{workspace_id}/rate_limits` does not accept `model`. A string that matches no group returns a 404 error.